# Four Wrong Assumptions About Workflow Run Events

Each statement in bold sounds reasonable to someone new to dynamic workflows in Claude Managed Agents (beta), the feature that lets a session's agent launch a run across many threads. None of them holds.

**"Created means started."** `workflow_run.created` announces that the run exists, and a status event comes after it. Execution is signaled separately by `workflow_run.status_running`, sometimes a while later. A run that is idle from the outset might even report `workflow_run.status_idle` before it has ever reported running.

**"The paused state is called paused, and the event explains it."** The state's name is `idle`. The `workflow_run.status_idle` event carries a `workflow_run_id` and no cause. Reaching the session budget, the spending cap set when the session is created, is one possible cause, but this event alone can't confirm it. A message such as "out of budget" needs other evidence behind it.

**"Running is sent once per run."** It is sent at the start of execution and again on every resume after a pause at the budget. A run that hits the budget twice and is resumed twice, because the budget was raised each time, produces three `workflow_run.status_running` events. Code that runs one-time setup on this event should check whether it has already seen the run executing.

**"Every error type eventually shows up in a final result."** The exception is `max_workflow_runs_error`, which reports a start refused at the limit of open runs. It is confined to the `workflow_run.error` event. Because the refusal leaves no run behind, there is no `workflow_run.status_ended` whose `result.error` could repeat it.